Key revocation in Enterprise Frontier Safeguards (EFS) belongs to whoever holds the key. The holder can revoke it for the traffic that uses that key. If a platform serving customers with Claude holds the key, the platform can revoke it. If a customer holds a key of their own, that customer can revoke it for the traffic that uses their key.